Access to MCP tunnels in claude.ai is a separate step from holding the Claude Enterprise plan. Tunnels connect private Model Context Protocol (MCP) servers to claude.ai as custom connectors, and an Enterprise organization can use them only after it gets access. Anthropic turns the feature on per organization. The sole route is to ask your Anthropic account team and include the organization ID from **Organization settings > Organization and access**.